**Why a readership count comes up short**

Kwame, a data engineer at a publisher, built a counter for how often managers open the company's Claude usage analyses. One manager insists she opened a report with colleagues' names in it three times, yet the counter shows none of those visits.

His query against the Compliance API asks only for `claude_insights_report_viewed`. That activity covers a Smart Report (an aggregate analysis of the organization's usage) being viewed or downloaded in its default rendering, which identifies no member of the organization. Viewing or downloading the rendering that attributes findings to individual members is a separate activity, `claude_insights_report_attribution_viewed`. A count across both renderings needs both types:

```http
GET /v1/compliance/activities?activity_types[]=claude_insights_report_viewed&activity_types[]=claude_insights_report_attribution_viewed
```